**I ran `pip install "anthropic[aiohttp]"`. So my Claude calls go through aiohttp now, right?**

Not yet. The Anthropic Python SDK's default HTTP backend is `httpx2`, and you choose aiohttp through the async client's `http_client` argument. Import `DefaultAioHttpClient` alongside `AsyncAnthropic`, open the client with `async with`, and make your requests inside that block:

```python
import os
import asyncio
from anthropic import AsyncAnthropic, DefaultAioHttpClient


async def main() -> None:
    async with AsyncAnthropic(
        api_key=os.environ.get("ANTHROPIC_API_KEY"),
        http_client=DefaultAioHttpClient(),
    ) as client:
        message = await client.messages.create(
            max_tokens=1024,
            messages=[{"role": "user", "content": "Hello, Claude"}],
            model="claude-opus-5-6",
        )
        print(message.content)


asyncio.run(main())
```

Note the parentheses in `DefaultAioHttpClient()`: the argument takes an instance of the class.